**Which Bedrock permissions the gateway's task role needs**

Covering only foundation-model ARNs, or only inference-profile ARNs, is not enough for Claude apps gateway on AWS. The gateway reaches Amazon Bedrock through its IAM role, and when the task role's policy lacks one of those two ARN families, Bedrock answers with `403 AccessDeniedException`. To correct the policy, list both kinds of ARN as resources and allow both invoke actions on them. The actions to grant are `bedrock:InvokeModel` and `bedrock:InvokeModelWithResponseStream`.